**Q: Building an agent where Claude calls tools. When I return a tool result, is resending the thinking blocks optional?**

No. During a tool loop on the Claude API, you have to store the thinking blocks from Claude's responses and send them back. A thinking block is the part of a response that represents the reasoning Claude did before answering. Outside a tool loop, in other turns of the conversation, the requirement relaxes to a recommendation. It is still worth following, because the models that keep earlier thinking blocks use that reasoning. Storing the blocks on every turn and returning them each time covers both the required case and the recommended one.